**Why an Agent SDK script can fail after handling an error result**

A script may handle a result such as `error_max_turns` and still hit an exception containing text like `Reached maximum number of turns`. In other cases the exception arrives with no result message before it, as happens on a connection or process failure. A try block around the message loop covers both situations. The first comes from the Claude Agent SDK's single-shot `query()`, which throws (TypeScript) or raises (Python) after yielding an error result.

```typescript
import { query } from "@anthropic-ai/claude-agent-sdk";

try {
  for await (const message of query({
    prompt: "Find and fix the bug causing test failures in the auth module",
    options: { maxTurns: 30 }
  })) {
    if (message.type === "result") {
      console.log(message.subtype);
    }
  }
} catch (error) {
  console.log(`Session ended with an error: ${error}`);
}
```